**Q: Everyone on my team sandboxes Claude Code differently, or not at all. How do we get onto one setup?**

Start with Claude Code's preconfigured dev container and copy it into your repository. That is the recommended starting point for standardizing a sandboxed environment across a team.

A dev container isolates the full development environment, so the whole Claude Code process is inside the boundary, including file tools, MCP servers, and hooks. It requires Docker and takes medium setup effort. The usual isolation limits still apply inside it: a session that can reach the network can leak data Claude can read, and a session with write access to the project directory can change the code in it.